**Choosing which profile field to send**

Years ago, someone at Nkechi's consulting firm added a home-grown "work address" field to OneLogin profiles, and the Claude app was mapped to it. Recent hires have it empty, and they can't get into the firm's Claude Enterprise organization.

Nkechi should switch to OneLogin's standard **Email** field. It is the recommended and most reliable source for both SCIM provisioning (seat creation) and SAML single sign-on with Claude, because it is designed to hold a valid email address. Two situations call for the switch: custom user fields that are mapped but blank for some people, as in her case, and a Username field that holds a short name or employee ID instead of an email. She sets Email in the app's Parameters tab and in the SAML attributes, saves, and runs a full re-sync. The advice covers Enterprise plans and Console organizations using SCIM provisioning.